**Q: I need to research a licensing rule with AI. What should I work out before I write the prompt?**

For regulations, compliance requirements or industry trends, Claude Academy's AI Fluency for Small Businesses course recommends identifying four things first:

1. **The topic:** the specific regulation, policy or trend you want to understand.
2. **Your business context:** what you sell or provide, where you operate, who your customers are, and why the topic matters to your operations.
3. **What you need to know:** impact on your business model, compliance steps, deadlines, cost implications or competitive considerations.
4. **Time frame or geographic scope:** local, state or federal, and whether you mean recent changes in the past year.

Use those answers to write a detailed prompt, then share it with the AI.